**Why tool-design guidance carries over to Cloudflare Workers**

Everything in `tool-design.md` and `server-capabilities.md`, two files of Anthropic's `build-mcp-server` skill, holds without change for an MCP (Model Context Protocol) server on Cloudflare Workers. The reason is that the developer writes only against `this.server`, an instance of the SDK's own `McpServer` class. The remaining work, namely the streamable-HTTP transport, the routing of sessions and the Durable Object plumbing, is taken care of by a Cloudflare wrapper class called `McpAgent`.